Three days ago, Wen pushed an update to a bookkeeping plugin listed in the Claude plugin directory, and the new version still isn't live. He suspects the automated safety check and wants to see what it found.

The place to look is the developer portal at claude.ai/directory/manage. Wen opens his plugin's page there and selects the **Versions** tab, which shows results from the security scan, the check for behavior a plugin doesn't disclose. The result appears in one of two forms. The tab shows either **Didn’t pass the security scan** or the category of the finding, such as **Sends data to an undisclosed destination**. A later version that fails the security scan can't go live, and a new version that the scan flags can be held for a reviewer, so either result could explain Wen's delay.